One wasted sentence against one lost afternoon is the trade-off behind how skill descriptions are written in Anthropic's Small Business plugin. An unnecessary firing is the cheap error. The expensive error is a missed firing, because the owner loses hours and decides the whole thing doesn't work. Since the description alone determines whether a skill fires, the plugin's authoring reference, `skill_authoring.md`, gives authors the instruction "Lean toward over-triggering."